A small studio has an agent that triages bug reports from players of its game, using a stored login for the issue tracker. One developer is adding a detail view to the team's dashboard: click a stored login, and see information about that entry.

Claude Managed Agents keeps such a login as a credential, an individual secret inside a vault whose contents Anthropic manages on the developer's behalf. The GetCredential operation fetches a single one, and what it returns is the credential's metadata:

```
GET /v1/vaults/{vault_id}/credentials/{credential_id}
```

Both IDs are part of the path, so the dashboard has to know the vault as well as the credential. The TypeScript SDK method is `client.beta.vaults.credentials.retrieve`. Outside the SDK, the request includes `anthropic-beta: managed-agents-2026-04-01`, because Managed Agents is in beta.